Symmetry with `environment_id` might suggest that the agent ID is passed as `agent_id`, but the argument is named `agent`. This matters when Python code creates a session for an agent that was configured in the Claude Console with Claude Managed Agents, a beta feature. Both IDs are copied from Console and given, here with a `title`, to the Python SDK method `client.beta.sessions.create`:

```python
session = client.beta.sessions.create(
    agent="agent_01J8XkN5uT3vHpLqRfWdY2",
    environment_id="env_01K2mPsT7hNwR4jXuLvCqD8",
    title="My first session",
)
```